**How another organization's settings can reach a managed Claude Code computer**

A developer who isn't signed in to the admin's organization can log in to a Team or Enterprise organization, or use a Claude Console organization's login or API key, and get that organization's server-managed settings. Claude Code accepts claude.ai logins, Claude Console logins, and API keys on such a computer. What it turns away is a sign-in to a different organization managed in the Enterprise Admin Console. This is the behavior of the managed setting `allowedAdminConsoleOrgUUIDs`.